Signing with Anthropic alone isn't enough when a Claude deployment in Microsoft Foundry is hosted on Azure and has to qualify for HIPAA readiness, the Anthropic arrangement for protected health information (PHI). The Business Associate Agreement (BAA) with Anthropic and the HIPAA configuration on the Azure subscription are both required, yet one item remains: a BAA with Microsoft. Even with every item in place, Claude Code used through Foundry is excluded from HIPAA readiness.